A contractor splits her week between two clients, a yoga studio's booking site and a furniture maker's shop, and belongs to both of their Claude Console organizations. Today's work is for the furniture maker, and she wants her laptop signed in under the right one.

The `ant` CLI, Claude Platform's command-line tool, handles this during sign-in, which is the recommended way to authenticate for local development. With the CLI installed, she runs:

```bash
ant auth login
```

Her browser opens. Because this is her first time signing in, she is asked to make up to two choices. The organization comes first, and that choice applies only to people who belong to more than one. The workspace is selected next. She picks the furniture maker's organization and then the workspace for the shop project.